**`index`, `Index`, `Index()`, `index()`**

These are the four spellings under which the Claude SDKs let you read the position held in a `BetaFallbackState`, the state object of the client-side refusal fallback middleware (beta). The position identifies the fallback entry that took over.

| Spelling | SDK |
| --- | --- |
| `index` | Python, TypeScript, PHP, Ruby |
| `Index` | C# |
| `Index()`, with `SetIndex()` | Go |
| `index()` | Java |

The value is what you store to keep the in-memory state across processes. The Rust SDK and the `ant` CLI don't have this middleware.